How can an agent authenticate to GitHub with a token that it never holds? In self-hosted Claude Managed Agents, the credential is added outside the sandbox, while the Git traffic is in transit. The agent works in its cloned repository, and something else supplies the token for it. That component is your own self-hosted server, acting as a relay. Sessions can use it only for Git hosts you have allowed.